To find out why Zoom Meeting SDK code behaves in the sample yet breaks in one's own Android app, two comparisons and one confirmation are recommended. Manifest permissions and ProGuard/R8 rules get compared first, and the Gradle dependency graph is then compared in search of collisions. Lifecycle ownership also needs confirming, with attention to the handling of Activity recreation. These steps appear in the Android Common Issues page of the partner-built Zoom plugin for Claude, under the entry "Works in sample, fails in app."